Mei, an interior designer, asks Claude about a Figma file and gets only text, although the design appeared in the chat last week. Later it does show up, but clicking on it does nothing.

Figma is one of Claude's interactive connectors, which display live apps inside a conversation, and each symptom has its own checks. When the interface isn't appearing, Mei confirms that the connector is connected and enabled for the current conversation. She can also start a new conversation and ask Claude a question that the connector handles, such as reviewing a design.

When the interface appears but doesn't respond to interactions, she checks her internet connection, then refreshes the page or restarts Claude Desktop. If the issue persists, she disconnects Figma from her connectors and reconnects it.